Model Context Protocol (MCP) SEP-2243, created 2026-02-04 for the Streamable HTTP transport, shows how non-string tool parameter values appear in `Mcp-Param-{Name}` headers, the custom headers that expose tool parameters. Booleans, integers and floating-point numbers are written as plain text:

```http
Mcp-Param-Flag: true
Mcp-Param-Flag: false
Mcp-Param-Count: 42
Mcp-Param-Value: 3.14159
```

The lines correspond to the parameter values `true`, `false`, `42` and `3.14159`. The SEP is Final and records the design as accepted; the current MCP specification holds the authoritative requirements.